Seven skills divide up the work of one incident-focused plugin in the Claude marketplace. Assessing alerts falls to alert-triage, reviewing proposed deploys to deploy-check, drafting updates to incident-communications, and investigating outages to incident-response. Looking up shifts and coverage belongs to on-call, preparing post-incident reviews to retrospective, and judging whether a service is down, healthy, or deteriorating to service-health. All seven come with the Rootly plugin for Claude.